**How to get oriented in a Salesforce org over REST**

These steps follow the Salesforce REST API reference that ships with the salesforce plugin in Anthropic's claude-tag-plugins repository (`salesforce/skills/salesforce-api/references/api.md`).

1. **Build the base URL.** Requests go to `${SALESFORCE_INSTANCE_URL}/services/data/vXX.0/`, where `vXX.0` stands for an API version. The reference itself works with `v66.0`, the Spring '26 release.

2. **Set the headers.** The first goes on every request, and the second on any request that has a body.

```
Authorization: Bearer ${SALESFORCE_ACCESS_TOKEN}
Content-Type: application/json
```

3. **See which versions are available.** Call `GET /services/data/`, leaving the version segment off, to list every API version that the org supports.

4. **Check the token.** `GET /services/data/vXX.0/` lists the resources offered by that version, and it is a good sanity check that authentication works.

5. **List the objects.** `GET /sobjects`, under the versioned base, is the global describe. It returns the names, labels and flags of all sObjects, the object types such as `Account`. To see which records the authenticated user has viewed recently, call `GET /recent`, which accepts a `limit` parameter.

6. **Look at sample rows.** SOQL, the query language run by `GET /query`, has no `*` for field lists. Three expressions expand to groups of fields in its place: `FIELDS(ALL)`, `FIELDS(CUSTOM)` and `FIELDS(STANDARD)`. The first two work only when the result set is bounded to 200 rows or fewer, through `LIMIT 200` or an `Id IN (...)` list. `FIELDS(STANDARD)` carries no such cap.

```
SELECT FIELDS(ALL) FROM Account LIMIT 200
```

All three `FIELDS()` forms are intended for exploration only.